**Checklist before pulling the Activity Feed**

*About to write a nightly job that fetches organization activity from Claude Platform on AWS. What has to be in place before the first run?*

The Activity Feed is part of the Compliance API. It is the organization-wide audit log, and it includes access transparency events. Your job reads it with `GET /v1/compliance/activities`, and two things must be ready:

1. **Setup:** the Compliance API has to be set up for your organization. Until then, the route returns an error.
2. **Permission:** the job's principal needs the IAM action `aws-external-anthropic:ListComplianceActivities`.

Write that statement with `Resource: "*"`. The action is account-scoped, so a workspace ARN has no effect on it.